Before posting her Claude invitation link to a neighborhood group, a paralegal in Seattle wanted to read the fine print. She knew the basics of the giveaway from a friend: referrals earned entries, and winners received four months of the Max plan. A secondhand summary was not enough for her. The complete details of the Claude 4 Invite Contest, including eligibility requirements and rules of play, were set out in the Claude 4 Invite Sweepstakes Official Rules, and Anthropic asked participants to review them. The name used "Sweepstakes" rather than "Contest," but it covered the same promotion. The headline conditions were that participants be existing Free, Pro or Max users, at least 18 years old and in an eligible country or region.